# Worked example: adding and refreshing a marketplace archive in Claude for Government

An organization owner downloads the ZIP of a repository that publishes four plugins. In Claude for Government this is a marketplace archive, a single file that holds several plugins.

**First upload.** She opens **Settings > Config** in the admin portal, opens the **Plugins** card, clicks **Add plugins** and drops the file. Two of the four show a **Runs code** marker in the preview, a warning that they can run code on a member's machine, for example through hooks or an MCP server. She has already read the contents of all four, marked and unmarked, because she is responsible for what she distributes. The two marked plugins need her confirmation of trust before they are added, and one confirmation covers both.

**After adding.** The two rows still display **Runs code**. All four plugins have the **Members choose** install behavior, the starting value for marketplace plugins, which means that members install them on their own in Claude Desktop.

**Refresh.** Later the repository drops one plugin and revises the others. She uploads the new archive under the same **Tag**, which the preview has filled in from the marketplace's name. Since the new archive lacks one plugin under that tag, the upload would remove it. Her members still use it, so she chooses in the preview to keep it.